Developers using `claude-opus-5`, `claude-opus-5-5` or `claude-opus-5-6` have access to a Claude Platform beta that lowers the caching cost of retrying a refused request on another model. So do those using `claude-sonnet-5-5` or `claude-sonnet-5-6`, `claude-fable-5`, `claude-fable-5-1` or `claude-fable-5-2`, and `claude-mythos-5-1` or `claude-mythos-5-2`. These ten model IDs make up the supported list for fallback credit, whose beta header is `fallback-credit-2026-07-01`.